**Q: When the litigation-legal setup asks for the theory of my case, can I just summarize the complaint? That's what it wants, right?**

Not quite. Part B of the firm-associate path in the `/cold-start-interview` skill, part of Anthropic's claude-for-legal litigation-legal plugin, asks for the story: "Not the complaint — the story. If you had to tell a jury why we win in two sentences, what are they?" It then captures your theory in a paragraph, the other side's theory in a paragraph, and the pivot fact, meaning the fact the case turns on. It also records key facts for you, key facts against you (the ones you're worried about), and the legal issue that matters most.